**Test results are useful, but what I really want to read is what Anthropic decided about releasing Claude Fable 5.1. Does any document record that?**

Yes, the system card does. The joint system card for Claude Fable 5.1 and Claude Mythos 5.1 has two kinds of content: safety evaluations, and the deployment decisions for both models. So the document that reports the evaluations is also the one you want for the decisions.

It's on Anthropic's main site rather than in the Claude Platform docs: https://www.anthropic.com/claude-fable-5-1-mythos-5-1-system-card. Because one card covers the pair, you'll find the deployment decisions for Claude Mythos 5.1, the model limited to organizations verified through Anthropic's verification programs, in the same place as those for Claude Fable 5.1.